# Troubleshooting: `stdout` is missing from a code execution result

**Applies to:** responses from the beta Claude Messages API (`POST /v1/messages`) that contain `code_execution_tool_result` blocks.

**Symptom.** A Python client reads `block["content"]["stdout"]` and sometimes hits a `KeyError`.

**Background.** A `code_execution_tool_result` block has a `tool_use_id` and a `content` field with three possible shapes. Only `code_execution_result` has `stdout`. That shape also includes a `stderr` string, a numeric `return_code`, and a `content` array of `code_execution_output` blocks, each with a `file_id`.

**Cause 1: the code called web search.** When Python code that Claude ran with the code execution tool called the web search tool, the API sends `encrypted_code_execution_result` in place of `code_execution_result`. Standard output is then in `encrypted_stdout`. The `stderr` string, the `return_code` and the array of `code_execution_output` blocks are still present.

**Cause 2: the tool returned an error.** A `code_execution_tool_result_error` object carries an `error_code` of `invalid_tool_input`, `unavailable`, `too_many_requests` or `execution_time_exceeded`.

**Fix.** Branch on the inner `type` before reading any field.

```python
inner = block["content"]
if inner["type"] == "code_execution_tool_result_error":
    print(inner["error_code"])
else:
    file_ids = [o["file_id"] for o in inner["content"]]
    print(inner["return_code"], inner["stderr"], file_ids)
    if inner["type"] == "code_execution_result":
        print(inner["stdout"])
```

**Related check.** A handler that matches these type names exactly will skip bash output, which uses different names. The outer block is `bash_code_execution_tool_result`, with its own `tool_use_id`. Its `content` is a `bash_code_execution_tool_result_error` or a `bash_code_execution_result`. The latter has `stdout`, `stderr` and `return_code`, and lists `file_id` values in `bash_code_execution_output` blocks.